Eleven tools are available to Claude for working with a connected Drive. Six have names that begin with search, list, read, download or get: `search_files`, `list_recent_files`, `read_file_content`, `download_file_content`, `get_file_metadata` and `get_file_permissions`. The other five are `create_file`, `copy_file`, `update_file`, `share_file` and `trash_file`. Together they make up the tool list of the Google Drive listing in the Claude marketplace.